Many kinds of event arrive on a Claude Managed Agents stream, and a PHP consumer usually displays only a few of them. Status events such as `session.status_idle`, for instance, need no printed output and can be checked in separate `if` statements. To act on the chosen types and skip the remainder, code using the PHP SDK's beta sessions API dispatches on the type string with a `match` expression that ends in a `default => null` arm.

```php
match ($event->type) {
    'agent.tool_use' => print("tool: {$event->name}\n"),
    'session.error' => print("error: " . ($event->error?->message ?? 'unknown') . "\n"),
    default => null, // anything else is ignored
};
```